**I keep a mix of file types in my project. Am I right that jdtls-lsp only covers Java source files?**

That matches the plugin's documentation. The README for jdtls-lsp, Anthropic's Claude Code plugin for the Java language server Eclipse JDT.LS, lists exactly one supported extension: `.java`. Files ending in `.java` are the ones for which the plugin offers code intelligence and refactoring in Claude Code. No other extension appears in its list of supported extensions, so the rest of a mixed project falls outside what the jdtls-lsp README describes as supported.